Blue Star Families (https://bluestarfam.org/) is the organization named as partner in building a Claude connector that helps military and veteran families find resources and access them. The product of that partnership supplies Claude with a reviewed list of programs and appears in the Claude marketplace as Military and Veteran Family Assistant.